**Q: Does an `ant apply` agent file have its own syntax for turning on multiagent features, or a separate config file?**

Neither. When a Claude Managed Agents (beta) agent is defined in a file for `ant apply`, the `multiagent` block goes in that file's YAML frontmatter. It is the same block you would pass to `client.beta.agents.create` in the Python or TypeScript SDK, written as YAML. To enable dynamic workflows, which let the agent start runs that spread work across many agents, the frontmatter includes:

```yaml
multiagent:
  type: multiagent_20261001
  workflows:
    type: enabled
```

Workflows default to enabled on this type, but write the setting out anyway. The agent's system prompt should also say when to start a run.